`gcloud auth application-default login` sets up Application Default Credentials (ADC) for local development against Claude Models on Google Cloud (Anthropic managed). ADC is the Google mechanism from which the SDK client gets its access token when you pass no other credential. A second gcloud command confirms that ADC works by printing an access token:

```bash
gcloud auth application-default login
gcloud auth application-default print-access-token
```